**New to the Compliance API here. Which event shows up when a user asks for a better seat or a higher limit?**

You want `admin_request_created`. In the Compliance API activity feed (`GET /v1/compliance/activities`), this activity records an admin request created by a member of the organization. It covers seat upgrades, role upgrades, limit increases, requests to join the organization and end-user invites.

All of those arrive under the same activity type, and each record carries a `request_type` string. The approval or dismissal of a member's request is a different activity type, `admin_request_resolved`, so query for both if you want the requests and their answers.